**Q: What's the command to install a Claude Code mod?**

A mod installs as a plugin, from a marketplace. Write the plugin's name, then `@`, then the marketplace's name. These examples install a plugin named `token-chart` from a marketplace named `your-org`.

Inside a Claude Code session:

```
/plugin install token-chart@your-org
```

From your shell:

```
claude plugin install token-chart@your-org
```

Consider who published the mod before you run either command. A mod is JavaScript or TypeScript code that runs with your permissions: it can read and write your files, start processes, and make network requests. Install mods only from authors and marketplaces you trust.